The code-review skill belongs to the Engineering plugin in Anthropic's GitHub repository anthropics/knowledge-work-plugins, where it is defined in the file `engineering/skills/code-review/SKILL.md`. It directs Claude to review code changes "with a structured lens on security, performance, correctness, and maintainability." The Engineering plugin is primarily designed for Cowork, Anthropic's agentic desktop application, and it also works in Claude Code.